No shares on the page is what the Claude Enterprise Plugins API returns for a member-owned plugin whose owner has shared it with nobody. The same empty page can also arrive with more results still to fetch, and a non-`null` `next_page` is the sign of that. Only `"next_page": null` marks the end. Python code can leave that check to the SDK, which pages automatically when it iterates over `shares.list`:

```python
client = anthropic.Anthropic()

shares = client.organization.plugins.shares.list("plugin_01Mr2wP7sU3aJ8vX5cY6nS9t")
is_unshared = not any(True for share in shares)
```